`group_by[]` accepts dimension names such as `model`, `inference_geo` and `speed`, and a request may repeat it:

```text
group_by[]=speed&group_by[]=model
```

On `/v1/organizations/usage_report/messages`, any dimension available for filtering is also available for grouping: API key, workspace, model, service tier, context window, data residency or speed. The query parameter belongs to the usage endpoint of the legacy Usage and Cost API, which Claude Platform supports for Claude Console organizations.